A genomics tooling company wants its pipeline-debugging agent to run commands on the cluster where its jobs execute. Its Claude access goes through Claude Models on Google Cloud (Anthropic managed). The sprint board has a card that reads "download the ready-made runner and start it."

The goal calls for a self-hosted sandbox in Claude Managed Agents (beta), but the card describes a step that this platform doesn't offer. Here you write your own worker instead of running a prebuilt worker. The worker is the program that carries out the agent's bash and file tool calls on your machines and sends each result back, while Claude runs on Anthropic's side and determines which tool to call next. The card should become a development task. The worker that the team writes authenticates with the platform's credentials rather than an environment key, and its sessions can't use memory stores.